`anthropic_beta_vault`, the credential vault resource of the Anthropic Terraform provider (public beta), exposes four read-only attributes, all of type String. `id` is the vault's unique ID and has the form `vlt_...`. `created_at` and `updated_at` are timestamps in RFC 3339 format. `archived_at` records when the vault was archived and is null if the vault has not been archived.